**I remember Claude topping out at 1,568 px. Is there a beta header that unlocks higher-resolution images?**

No header is involved. Claude models fall into two image resolution tiers, each defined by a maximum long edge and a maximum number of visual tokens (28×28-pixel patches of the image):

| Tier | Models | Max long edge | Max visual tokens |
| --- | --- | --- | --- |
| High-resolution | Claude 4.7 and later models | 2,576 px | 4,784 |
| Standard | All other models | 1,568 px | 1,568 |

The 1,568 px figure you recall still holds for standard-tier models such as Claude Haiku 4.5. On Claude 4.7 and later models, including Claude Opus 5.6, high-resolution support is automatic, with no beta header and no client-side opt-in.